More RAM was given to the agent server at a board-game publisher once its rules-editing sessions got heavy. That happened after the upgrade, so the pre-upgrade configuration, which a rollback brings back, knows nothing about it.

Before rolling back self-hosted Claude Managed Agents, repeat any memory limit that the server has now in the old release's files. The place depends on how the deployment runs:

- **Kubernetes:** set it in `server.resources.limits.memory`.
- **Docker Compose:** set it on the server's service in the old `docker-compose.yml`.

Skipping this can cost sessions for good, because a session that has outgrown the old release's limits ends permanently at its next turn. Raised values of `limits.max_event_read_bytes` and `limits.max_model_request_bytes` need copying too, except for 0.16.x or earlier, which doesn't start with either setting.